**Q: When I've opened a subagent's transcript in Claude Code and start typing, who am I talking to? I assumed every slash command goes to the agent I'm viewing.**

Only some input goes to the viewed agent. With the transcript of a fork or other subagent open, your follow-up messages and any skills you invoke go to that agent. On Claude Code v2.1.314 or later, `/btw` also answers from the open transcript.

Other built-in commands go to your main conversation, even though a different transcript is on screen. Claude Code adds safeguards for several of them: it asks you to confirm `/compact`, `/clear`, and `/rewind`, and it doesn't run `/model` or `/fast` from that view.